**Leftover processes on a shared server**

Noor administers a research group's shared Linux machine. She kept finding `claude` processes still running after students' Python scripts had exited, and she had written a cron job to kill them each night. The scripts used an old release of the Claude Agent SDK for Python, which runs the CLI as a subprocess.

An upgrade addresses the cause. Version 0.1.74 registered an atexit handler, which is a function Python runs as the program exits. The handler terminates live CLI subprocesses when the parent process exits, preventing orphaned `claude` processes from leaking.

Since the SDK registers the handler itself, Noor asked the students to upgrade the `claude-agent-sdk` package to 0.1.74 or later in their environments.